Nine headings organize how a protocol treats adverse events. Two are definitions, one for adverse events (AE) and one for serious adverse events (SAE). One is for classifying an adverse event, and one sets the time period and frequency for event assessment and follow-up. Four concern reporting: of AEs, of SAEs, of events to participants, and of pregnancy. One more is for events of special interest. They make up Section 8.3 of `FDA-Clinical-Protocol-Template.md`, the template in the clinical-trial-protocol skill of Anthropic's anthropics/healthcare repository.